**What `session.status_terminated` settles and what it leaves open**

In Claude Managed Agents, `session.status_terminated` settles one question: the session has ended and can never be used again. The event type does not say how things went, because the platform emits it for a session that completed and also for a session that ended in error. Client code that maps this event straight to a "failed" label will therefore mislabel sessions that finished normally. After either outcome, the end is irreversible.